# Troubleshooting Contract to Ledger Extraction in Claude Cowork

In contract to ledger extraction, Claude Cowork reads executed contracts and fills a revenue recognition (rev-rec) intake sheet with ASC 606 fields. The entries below cover problems with setup and output.

**The Finance plugin isn't available to me.**
Your admin may manage plugins and may not have made it available yet. Continue without it. The plugin is optional for this workflow, and the extraction prompt does not depend on it.

**The sheet came back with generic contract metadata.**
Name the exact fields in the prompt: performance obligations, standalone selling price, contract term, billing schedule and variable consideration. An explicit list of ASC 606 inputs brings back the columns your policy uses. Keep the request to flag contracts that don't match a standard pattern for your review before booking.

**I'm feeding in one PDF at a time.**
Ask for extraction from "every executed contract." Claude then works through the whole batch in one pass, and the intake sheet covers the week's contracts.

**Column order, names or dropdown values don't match our sheet.**
Drop a filled example sheet into the working folder. Claude matches its column order, naming and dropdown values exactly.

**It's hard to trace a value back to the contract.**
Add this line to the prompt so the audit trail is one click from the value:

```
cite the section number for each extracted field
```

**I want to compare the contract with what sales recorded.**
Add the Salesforce connector. It is optional, and its role is to cross-check deal terms against what the opportunity record says was sold.